Compounded quality loss is the reason to avoid chaining talking-avatar segments through an extracted final frame. The PNG extraction re-encodes the image and costs color and sharpness, and the loss grows when Seedance 2.0's image-to-video (i2v) model renders fresh video over that frame. An angle-shifted nano-banana-2 edit is the recommended reference for the next segment. The QuickDesign skill's UGC video pipeline calls the discouraged technique "last-frame-as-first-frame continuation".